A retailer adopting a new inventory-forecasting product proposes to keep its Claude data bucket in a Google Cloud project it already has. Until two weeks ago, that project held similar buckets for a previous vendor.

The project won't do. Under Enterprise Frontier Safeguards (EFS), the beta feature on Claude Models on Google Cloud (Google managed) that stores retained prompts and responses in Cloud Storage, a project can hold EFS buckets for only one organization. Buckets that the forecasting vendor sets on the retailer's user profile count as the vendor's. If another organization has had EFS buckets in the project in the last 33 days, the end customer has to use a separate project. Two weeks falls inside that window. The rule applies equally whether the other organization is another platform's or the retailer's own.